**Array filters on `user_usage_report`**

`GET /v1/organizations/analytics/user_usage_report`, the legacy Claude API per-user token report for Claude Enterprise organizations, accepts these filters, each holding up to 100 items:

- `user_ids[]`: tagged user IDs.
- `models[]`: defaults to all models.
- `products[]`: defaults to all products.
- `slack_channel_ids[]`: usage from specific Slack channels.
- `speeds[]`: `fast` or `standard`.
- `context_windows[]`: pricing tier `0-200k` or `200k-1M`.
- `inference_geos[]`: `global`, `us` or `not_available`, the last matching rows with no region set.

```
GET /v1/organizations/analytics/user_usage_report?starting_at=2026-03-01T00:00:00Z&speeds[]=fast&context_windows[]=200k-1M
```